During a code review, a team lead sees a request sent to a Zoom host with "sa" in its name and suspects a typo. It is a real address: `api-sa` is the Saudi Arabia host. The Zoom plugin's `build-zoom-rest-api-app` skill (anthropics/knowledge-work-plugins) lists eight regional base URLs for the Zoom REST API, all shaped as `https://api-<region>.zoom.us/v2`:

| Region | URL |
|---|---|
| Australia | `https://api-au.zoom.us/v2` |
| Canada | `https://api-ca.zoom.us/v2` |
| European Union | `https://api-eu.zoom.us/v2` |
| India | `https://api-in.zoom.us/v2` |
| Saudi Arabia | `https://api-sa.zoom.us/v2` |
| Singapore | `https://api-sg.zoom.us/v2` |
| United Kingdom | `https://api-uk.zoom.us/v2` |
| United States | `https://api-us.zoom.us/v2` |

Singapore is `api-sg` and Saudi Arabia is `api-sa`, two codes that are easy to confuse. The address without a region code, `https://api.zoom.us/v2`, is the global default.